**When a ticket or email steers the agent**

Tickets, emails and fetched pages are written outside your control, yet they can reach an agent when a script forwards a tool result containing them. With async tools in Claude Managed Agents (beta, header `managed-agents-2026-04-01`), where scripts make the tool calls, two risks follow. The agent might take the text to be the result of a call that is still open. Someone able to shape the text might also try to redirect the agent, an attack called indirect prompt injection. How the agent interprets a result should therefore never be what blocks a risky step.